"Agentic certification for the industrial economy" is the tagline of a plugin in the Claude marketplace. Anyone looking for that plugin will find it under the name Isometric, at the address claude.com/marketplace/plugins/isometric. The marketplace page also provides an "Add to Claude" link, through which Isometric can be added to Claude.